**Q: I live in the terminal. Can I load the Claude Science plugins into Claude Code and work from there?**

Not yet. Claude Science plugins don't work in Claude Code. You can use Claude Science (beta) in chats in Claude on the web and in the Claude desktop app. It needs a Pro, Max, Ultra, Team, or Enterprise plan, and it isn't available to some Team and Enterprise organizations yet.

Claude Code does help with one related job. If you can't add your chats from the closed standalone Claude Science app to Claude, and you're allowed to use Claude Code with them, it can read those chats and save them on your computer, along with copies of your files.